**A receiver that wants both a credential and an agent token**

Picture an MCP server that lists tools only when a request carries a vault credential from self-hosted Claude Managed Agents, and that also checks the agent's signed identity token. Test it by running a Managed Agents session. Then get its owner to confirm that the credential alone, without the token, is refused, since a session can't demonstrate that. The command-line tester can't demonstrate it either, and against this receiver it always fails, because `cma-server check-gateway` sends no vault credential.